Before relying on prioritized handling through the Claude Messages API, check the model ID against this list: `claude-haiku-4-5-20251001`, `claude-sonnet-4-6`, `claude-opus-4-5-20251101`, `claude-opus-4-6`, `claude-opus-4-7`, `claude-opus-4-8` and `claude-fable-5`. Only these select models support service tiers, the legacy Claude API feature. A listed model is not enough for Priority Tier, which also requires an existing capacity commitment, and such commitments can no longer be purchased.